A junior developer at a tutoring company is embedding Zoom classes in the company's website. A colleague tells her that the better video features depend on a browser capability for sharing memory, and she wants to know what that capability is and where to read about it.

The capability is SharedArrayBuffer (SAB), a web API that enables shared memory in JavaScript. It significantly improves performance for features built on WebAssembly, and Zoom uses it to power advanced features. The partner-built Zoom plugin in Anthropic's knowledge-work-plugins GitHub repository, a Claude plugin for planning, building and debugging Zoom integrations, covers it in a Meeting SDK Web reference. The file is `partner-built/zoom-plugin/skills/meeting-sdk/web/concepts/sharedarraybuffer.md`. It explains which features need SharedArrayBuffer, how to enable it through cross-origin isolation, and how to configure particular hosting platforms.